The Ratio Nomenclature Rule of the S&P Global plugin's `earnings-preview-single` skill fixes how valuation ratios are labeled in its earnings previews. Each ratio must be marked explicitly as LTM (Last Twelve Months) or NTM (Next Twelve Months), and the words "trailing" and "forward" are never used. The rule also requires both LTM P/E and NTM P/E to be computed and displayed in the competitor comparison table.